Sofia, a backend developer, has months of Claude Code and Cowork sessions on her laptop and one refactoring job running in the cloud. Her company is leaving Claude Enterprise, and she wants all of it in the new setup.

The import wizard in Claude Desktop on 3P (Claude Desktop on a third-party inference provider) has a Cowork & Code step for sessions already on the computer. Sofia chooses how far back to go. The sessions are copied, not moved. This step isn't available if her admin limits import to specific organizations.

The cloud job is different. The wizard imports only sessions on the computer, so Cowork and Code sessions in the cloud don't come over. Sofia has to finish or download that work before the cutoff date, the last day users can access work in claude.ai.